An operations manager at a marketing agency wants the developers to have a coding assistant and also wants them to be able to chat with Claude in a browser. He has no infrastructure engineer to spare and would like billing in one place. Claude for Teams or Claude for Enterprise fits his case, and these plans are the recommended way for most organizations to deploy Claude Code.

A single subscription gives each team member both Claude Code and Claude on the web. Billing is centralized, and no infrastructure setup is required. The other options, such as the Anthropic Console, Amazon Bedrock, Claude Platform on AWS, Google Cloud's Agent Platform and Microsoft Foundry, do not include Claude on the web. Comparing those options makes sense when an organization has specific infrastructure requirements, which his agency does not.